# Decision Guide: Does This Project Need an MCP Client, an MCP Server, or Both?

Developers who are new to the Model Context Protocol (MCP) often assume that they must write both halves of it. Most real-world projects implement just one: either an MCP client or an MCP server. The Claude Academy course "Building with the Claude API" does build both in a single project, but it does so as a teaching device, so that learners can watch the two sides work together.

**Signs that the client is the part to build**

The client is the right piece when an application needs to communicate with an MCP server and use the functionality that it provides. For an application built on Claude, that need comes down to two tasks:

1. Obtaining the available tools, so that they can be passed along to Claude. The client does this with a ListToolsRequest, and a custom client class exposes it as `list_tools()`.
2. Executing a tool when Claude requests it. The client does this with a CallToolRequest, exposed as `call_tool()`.

**What the client gives the application**

It serves as the link between application logic and the MCP server. Application code calls simple methods, and the details of the underlying connection stay inside the client.

**Where to put it**

The MCP client belongs inside the application's own server. From there it exchanges messages in both directions with the MCP server, which is separate. A backend that contains an MCP client is therefore on the client side of MCP, even though it is called a server in everyday speech.

**When both make sense**

Building the pair is useful for learning how the two sides interact, as in the course project. It is not the usual arrangement in real projects.